Replay Theater, a Claude Code mod that shows the last turn's file edits as diffs, keeps each diff short. It retains only one line of context around each change and caps each step at 12 lines. The reason given in its README is that a Write tool call can replace a whole file. Lines past the cap are summarized as "… N more lines", and a skipped run of unchanged lines shows as "⋯".